A user profile on the Claude API has to be paired with requests to do its work. After you create one for an end customer (a customer using Claude through your product or platform), Anthropic gives it an ID, and that ID goes on every request you make for the customer. Creation alone is half the job. The next setup step is a check that your end customers' requests do carry a user profile ID.